During an audit of two Linux servers, Adaeze finds folder permissions that look wrong. On the first, `/usr/libexec/claude-desktop-ssh/srv` belongs to a deployment account. On the second, that account can write to `/usr/libexec`. Both servers hold the remote server and Claude Code preinstalled for Claude Desktop SSH remote sessions.

The two findings call for different responses. When `/usr/libexec/claude-desktop-ssh` or a folder inside it has a wrong owner or mode, Adaeze works as root: she notes the versions that the folder holds, deletes the folder, and installs each of those versions again. Then she rechecks owners, modes and checksums and ends programs still running from deleted files, which also ends the work under them.

The second server is more serious. If root doesn't own a folder above `/usr/libexec/claude-desktop-ssh`, or another account can write to it, she treats the host as compromised.